Every Monday, Hassan opens his laptop and types the same request into Claude Code: audit the dependencies. A calendar reminder is the only thing that keeps the habit alive, and it fails whenever he is on leave.

Claude Code has two best options for running Claude on a recurring schedule. Cloud scheduled tasks, formerly called routines, run in the cloud, so they keep going when his computer is off. They can also trigger on API calls or GitHub events, and he can create one from the web, from the Desktop app, or by running `/schedule` in the CLI. Desktop scheduled tasks run on his own machine, with direct access to local files and tools. Since Hassan wants the audit to happen during his leave, a Cloud scheduled task fits. For quick polling inside a single CLI session, `/loop` repeats a prompt.